**I've maintained a few projects, and I assume the anthropic-sdk-rust rules only care about abuse posted publicly in threads. Private messages are outside them, right?**

No, that assumption is mistaken. The Code of Conduct of the Anthropic SDK for Rust, in the anthropics/anthropic-sdk-rust repository, lists "Public or private harassment" as unacceptable. Its other entries are harassment, intimidation or discrimination in any form; trolling, insulting or derogatory comments, and personal or political attacks; and publishing others' private information without explicit permission. The list ends with a broader item: other conduct that could reasonably be considered inappropriate in a professional setting. Behavior that isn't named individually can therefore still count as unacceptable.